**What comes inside the GL Reconciler plugin**

An IT administrator supporting a finance department has been asked to write down exactly what a Claude add-on contains before the accountants start using it. He needs an inventory.

The Claude marketplace listing for the GL Reconciler plugin names five items under "What's included". Four are skills:

- `audit-xls` audits a spreadsheet for formula accuracy, errors and common mistakes.
- `break-trace` root-causes a reconciliation break, meaning a mismatch between two sets of records, to its source transaction or posting.
- `gl-recon` reconciles the general ledger to the subledger for a trade date or period.
- `xlsx-author` produces a .xlsx file on disk.

The fifth item, `gl-reconciler`, is listed separately from the four skills. It finds breaks, traces root cause and routes the exception report for sign-off. The administrator should record `gl-recon` and `gl-reconciler` as two entries, since the similar names refer to different items.